"Upgrading from research preview" is the guide to follow when a research preview MCP tunnel in claude.ai runs a release earlier than 3.0.0; contacting your Anthropic account team is the alternative. The Claude Enterprise tunnel checks apply to such a tunnel only on release 3.0.0 or later. A tunnel is a research preview one if its page shows a **Beta** badge or **Beta token**, or has no **Connect tokens** section.